**Price of the first 1-hour request after 5-minute caching**

The first 1-hour cache request that adds a turn to a conversation cached at 5 minutes rewrites the whole prompt. Anthropic priced it on the Claude API at just over 100,000 tokens, at list prices with `max_tokens` at 16.

| Model | First 1-hour request | Turn that read the cache |
| --- | --- | --- |
| Claude Fable 5.1 | $2.01 USD | $0.026 USD |
| Claude Opus 5.5 | $0.80 USD | $0.020 USD |
| Claude Sonnet 5.5 | $0.40 USD | $0.010 USD |
| Claude Haiku 5.5 (long context prices) | $0.10 USD | $0.005 USD |